**Q: It makes me a little nervous that Claude now decides when to run a whole task. Will it go off and do things without checking with me?**

It depends on where the action happens. By default, unified Claude, the Claude Enterprise experience that joins chat and Cowork, works on files and code in its cloud workspace on its own. It asks before most actions outside that workspace, though "most" doesn't mean every one. Your organization decides whether you can change this default. You review what Claude makes before you use or share it.

Unified Claude isn't yet offered to organizations using zero data retention for Claude Code, the HIPAA-ready configuration, or customer-managed encryption keys.